For the safety side of a trial, a protocol may abbreviate Adverse Event as AE, Serious Adverse Event as SAE and Suspected Unexpected Serious Adverse Reaction as SUSAR. It may also write CTCAE for Common Terminology Criteria for Adverse Events, MedDRA for Medical Dictionary for Regulatory Activities, SOC for System Organ Class, DSMB for Data Safety Monitoring Board, ULN for Upper Limit of Normal and WOCBP for Women of Childbearing Potential. These nine expansions are among the sample entries that Claude sees in Step 4 of the clinical-trial-protocol skill in Anthropic's anthropics/healthcare repository.